**Recognizing a response with `"type": "rbac_role"`**

A Claude API response body whose top-level `type` reads `"rbac_role"` describes an RBAC (role-based access control) Role. In Anthropic's example, five other fields sit beside `type`: the role's `id`, its `display_name`, a `source` object, and the timestamps `created_at` and `updated_at`. This is the example body sent with HTTP status 200 by `GET /v1/organizations/rbac_roles/{rbac_role_id}`, the beta endpoint called Get RBAC Role. Access to it is limited to Claude Enterprise organizations.